An automation consultant is building a handler for a client whose warehouse staff use an old inventory application. The handler has to recognize the tool call that asks for a picture of whatever is currently on the display.

That call is the `screenshot` action of the computer toolset in the Claude Messages API. It arrives as a `ComputerScreenshotToolUseBlock`, a block with `type: "tool_use"`, an `id` string, a `caller`, `name: "screenshot"` and `toolset_name: "computer"`. Its input, `ComputerScreenshotInput`, is described as "Take a screenshot of the screen." The `caller` field says which party invoked the tool call: the model directly, or a server tool on its behalf. To route the call, the consultant can match on the pair of `toolset_name` equal to `"computer"` and `name` equal to `"screenshot"`.